In steps 2 and 3, the `/code-review` command of Anthropic's code-review plugin (anthropics/claude-plugins-official) gathers context ahead of the review itself. A haiku agent returns a list of file paths, not contents, for the relevant CLAUDE.md guideline files: the root CLAUDE.md if it exists, and any CLAUDE.md in a directory that contains files the pull request modifies. A sonnet agent then views the pull request and returns a summary of the changes.